**Decision guide: how GC AI assigns work to models and to its own infrastructure**

GC AI, a platform for in-house legal teams, uses Claude as the intelligence layer inside proprietary workflows that also draw on company-specific playbooks, institutional knowledge, and a privileged setup made for in-house teams. Anthropic's case study on the company shows four decisions. It refers to Claude, Sonnet, and Opus in GC AI's setup without version numbers.

**Which test decides?** GC AI evaluates leading models continuously, using real legal tasks: research questions, contract analysis, legal drafting, and structured explanations. The measure that matters most is how quickly a lawyer can turn an output into a final answer.

**Where did models differ most?** The team saw the strongest differences in contract analysis and clause interpretation. Co-founder and CEO Cecilia Ziniti said: "When identifying nuanced obligations or deviations from standard terms in agreements, Claude was more consistent in both spotting the issue and clearly explaining the reasoning behind it."

**Which Claude model handles which task?**

- Customer-facing workflows go primarily to Claude Sonnet, which GC AI uses for its balance of performance, speed, and cost.
- More complex reasoning tasks are the work for which Opus is reserved.

**What does GC AI build itself?** Large document sets are handled by purpose-built infrastructure. Ziniti noted that many users work with dozens of documents exceeding 100,000 tokens each, which quickly fills available context windows. GC AI responded with a proprietary knowledge management system that makes relevant documents, sections, and metadata available at the right time for each attorney's workflow.